Lucas, a freelance developer building a sales lookup tool for a bakery supplier, has his Anthropic credential ready and assumes it is the only one he needs for the tutorial he picked.

That tutorial, the Claude Cookbook guide "Text to SQL with Claude" (published September 23, 2024), which converts natural language questions into SQL, sets up two API keys. Both are stored as environment variables from Python: `ANTHROPIC_API_KEY` holds the Claude API key, and `VOYAGE_API_KEY` holds the key for Voyage, whose `voyageai` package the guide also installs.

```python
import os

os.environ["ANTHROPIC_API_KEY"] = "YOUR_ANTHROPIC_API_KEY"
os.environ["VOYAGE_API_KEY"] = "YOUR_VOYAGE_API_KEY"
```

The strings on the right are placeholders, so Lucas replaces each one with his real key. To match the guide's setup, he needs a Voyage key alongside his Anthropic one.